For a design review of a library-catalog assistant, a developer has one slide to fill: which special data terms exist for the Claude API, and what applies when a team has none of them.

Anthropic offers three data handling arrangements for the Claude API:

1. Legacy zero data retention (Legacy ZDR)
2. HIPAA readiness
3. Enterprise Frontier Safeguards (EFS ZDR), which is in beta

Coverage is listed feature by feature. The feature eligibility table in Anthropic's API and data retention documentation shows which API features each arrangement covers, so the developer checks every feature that the assistant uses against it.

Standard retention outside these arrangements is described elsewhere, in Anthropic's commercial data retention policy and its consumer data retention policy, both on privacy.claude.com. The slide ends up with three names, one beta label, a link to the table and links to the two policies.